# Versions of the ZDR eligibility list on Claude Platform

Companies that offer zero data retention (ZDR) to their own customers (end customers) on Claude Platform must check who is eligible on the models that the check covers. One way is to match end customers against Anthropic's eligibility list. The company then records a mark on each eligible end customer's user profile, naming the list version that it matched against by its `elst_` ID.

The list changes over time. Anthropic can add companies and remove them, and every such change produces a new version. A company detects one by repeating the first request that it uses to download the list with the API and comparing the returned ID with the ID it holds. A different ID means it's time to download the new file, which is then used for end customers who haven't been marked yet.

Versions can also be retired. A request that marks an end customer with a retired version's ID fails with a `400` error. The remedy is to match that end customer against the newest version and send the newest version's ID in the mark.

Neither event reaches back to earlier work. Marks that were already made stay as they are when a version is published or retired, so there is no need to resend them. Eligibility lasts in a similar way: an end customer who was eligible at the time you first served them with ZDR remains eligible after coming off the list, unless Anthropic tells you otherwise.

Claude Opus 5.6 has a dated rule for the moment that counts. For that model, the end customer has to be eligible when you first serve them with ZDR on or after February 1, 2027.